**My unit test asserts that a session pauses the instant the reported `list_cost` hits the cap. Sound logic?**

It's fragile, because the reported figure and the enforced figure aren't identical. In Claude Managed Agents (beta), list cost is the session's running total at public list rates, and budget enforcement uses the exact, unrounded value.

The `list_cost` shown on the session and on its events is in whole cents, rounded to the nearest cent. It can therefore read up to half a cent above or below the exact amount. A session capped at `"125"` ($1.25) could report `"125"` while the exact total is still slightly under the cap. Assert on the session-level `stop_reason` of `budget_reached` instead.